Removing a member from a Claude Team plan purchased directly on the web frees that person's seat, which stays available to assign to someone else. The removal generates no invoice and no credit, and it does not reduce the bill. The organization is charged for the seats on its plan at the start of each billing cycle, so the next invoice goes down only if an owner reduces the plan's total seat allocation before it renews.